# Review: a plugin manifest prepared as an update in Claude for Government

An organization owner in Claude for Government previously uploaded a plugin called `acme-skills` at version `1.0.0`. A colleague has revised its skills and submits the new archive with this manifest at `.claude-plugin/plugin.json`:

```json
{"name": "acme-skills", "version": "1.0.0", "description": "Agency writing skills"}
```

**`name`: correct, keep it.** An uploaded archive replaces an already added plugin when the manifest `name` matches. The version numbers play no part in that decision, so this archive will replace the current plugin.

**`version`: change it.** Replacement would happen with `1.0.0`, but each upload should carry a new `version` so that older Claude Desktop versions pick it up:

```json
{"name": "acme-skills", "version": "1.1.0", "description": "Agency writing skills"}
```

**Delivery: an upload is required.** The plugin stays at the version last uploaded until someone goes to **Settings > Config**, opens the **Plugins** card, clicks **Add plugins** and uploads the new archive. Members who have the plugin then receive it automatically.

**Level: check for a tenant plugin with this name.** Plugins are added at the tenant or organization level, and the tenant's plugins reach every organization, listed under **From levels above** on the card. If the tenant also delivers `acme-skills`, this organization's plugin takes priority over it for the organization's members.